**Q: How much does having the right contact matter in the lead-finder skill's ranking?**

In Anthropic's Small Business plugin, the lead-finder skill handles this through reachability, which is 20% of the lead score and measures how directly the owner can get in front of the decision-maker. Six routes are scored out of 10:

- A shared customer or mutual connection who would make an introduction scores 10.
- A named decision-maker with a verified direct contact scores 8.
- A named decision-maker whose contact is inferred but unverified scores 6.
- A named person who is not the decision-maker scores 4.
- A general company contact alone scores 3.
- A company with no contact route found scores 1.